**Two tunneled servers may end in different paths**

One server built on FastMCP's `streamable-http` transport is addressed at `/mcp`, while another Model Context Protocol (MCP) server might answer at `/` or somewhere custom; that server's documentation tells you which. The difference exists because the proxy in a Claude Platform MCP tunnel (research preview) passes the path along unchanged to the server in your network. The tunnel's contribution to the URL is the host, which has the form `<subdomain>.<your-tunnel-domain>`.